# Upgrading self-hosted Claude Managed Agents: an overview

Self-hosted Claude Managed Agents is deployed on either Kubernetes or Docker Compose. An organization that wants access requests it through its Anthropic account team.

Each release ships as a `.tar.gz` archive, and the name of the archive that you installed from contains your release number. Any deployment on a release earlier than 0.20.0 should upgrade, and it can move to 0.20.0 in one step. A team several releases behind does not have to install the intermediate releases first.

Two properties of the upgrade to 0.20.0 shape the planning. The first is downtime: the server is unavailable while you switch releases, so the work needs a maintenance window. The second is a migration, meaning a change to the database schema, and this change can't be undone. Going back to the earlier release might therefore require restoring a backup, and a restore loses everything written after that backup was taken.

Patch releases are lighter. A patch release is one where only the third number of the version changes, and it carries no migration. You can skip the backup, and you can skip the "From" lists, which describe the changes to make when coming from each earlier release. Kubernetes deployments can also keep their servers running through a patch upgrade, an allowance that is stated for Kubernetes only.

The machine where you run the upgrade needs the new release's archive and the `age` encryption tool. The backup commands use `age`, and the required version is 1.4.0 or later.